Fourteen tools come with one SEO (search engine optimization) plugin in the Claude marketplace. Half of them carry research in their names: `audience_research`, `backlinks_research`, `competitors_research`, `keyword_research`, `organic_research`, `paid_search_research` and `shopping_research`. A pair refers to reports (`execute_report` and `get_report_schema`), and another pair to overviews (`domain_overview` and `traffic_overview`). Completing the set are `site_audit`, `position_tracking` and `projects`. The plugin that supplies all of them to Claude is Semrush.